Product review, ship review and design review were historically very important for getting teams aligned at DoorDash, and they existed for good reason. Once development with AI sped up, those same processes turned into heavy friction. The problem showed up particularly on user-facing features, which need agreement on design and product from several functions in a way that platform changes and code migrations do not. Co-founder Andy Fang identified this as DoorDash's challenge in an "Office Hours with Boris Cherny" interview.